Host, port and URL query rules decide whether a self-hosted Claude Managed Agents server starts after an upgrade, whichever release you upgrade from. The host must be named in the database connection string, in its PostgreSQL service file, or in `PGHOST`. Give a single port or one port for each host. The query, the part of a URL after `?`, must not give a different user, password, host, port, or database from the rest of the URL. If it does, keep the query's value and delete the other.